An onboarding script that sends member invites in a Claude Console organization can't rely on a Console Admin API key under default settings. It needs an access token that has the `org:admin` scope, which a user must hold the admin role to obtain. The reason is that Claude Platform's Admin API treats inviting a member as a sensitive action, and in Claude Console organizations such actions are limited to that token type by default.